**Q: Can't I just blast a "we miss you" email to everyone who stopped buying? Seems a lot quicker.**

The review-reputation skill in Anthropic's Small Business plugin steers away from that, on the grounds that generic "we miss you" mail is exactly what these customers already delete. It designs a win-back, a message meant to bring a lapsed customer back, as one message per customer that references something real. Its examples of real references are what the person bought, what was fixed, and the season their equipment gets serviced. A customer whose equipment is due for seasonal service, for instance, would get a message mentioning that timing. Each message is drafted for the owner's approval and sent one at a time.